A Mac running a macOS release older than 13.3 does not meet the requirement for the Claude add-in in desktop Excel, and the route for that machine is Excel on the web in a current browser. With macOS 13.3 or newer, the Mac app must be at least version 16.46, build 21011600. Windows needs a Microsoft 365 subscription and build 16.0.13127.20296 or newer. These minimums, together with Excel on the web, make up the supported versions of Claude for Excel.